An engineer on a firmware-audit service running `claude-mythos-5` has a pull request ready that swaps in the newer model ID everywhere. Before it merges, one thing needs checking: whether the organization can use the new model at all.

Claude Mythos 5.2 (`claude-mythos-5-2`) is the counterpart to Claude Fable 5.2, with the same capabilities. It is available only to organizations verified through Anthropic's verification programs, and the Cyber Verification Program is one example. The order of work is therefore to confirm that the organization has access to Claude Mythos 5.2 first, and to change model IDs second. Once access is confirmed, the edit in Python is one line:

```python
model = "claude-mythos-5"  # Before
model = "claude-mythos-5-2"  # After
```